**Briefing: the launch of async tools for Claude**

Anthropic launched async tools on December 9, 2026. The feature arrived as generally available in the Messages API. It was also offered in Claude Managed Agents, a product that was in public beta on that date.

**What the feature changes.** Some of the tools that Claude calls during a task take a long time to return, such as a software build or a test run. Async tools stop that wait from holding up the rest of the task. On a supported model, Claude can carry on working while the build or the tests finish.

**Supported models.** At launch, async tools were available on Claude Opus 4.8 and newer models.

**Where it can be used.** Availability at launch depended on the platform, which fell into one of two groups:

| Platform | Messages API | Claude Managed Agents |
|---|---|---|
| Claude Platform | Yes | Yes |
| Claude Platform on AWS | Yes | Yes |
| Claude Models on Google Cloud (Anthropic managed) | Yes | Yes |
| Amazon Bedrock | Yes | No |
| Claude Models on Google Cloud (Google managed) | Yes | No |
| Microsoft Foundry | Yes | No |

All six platforms carried async tools in the Messages API. Only the first three also carried them in Claude Managed Agents. The two Google Cloud offerings differ on this point, so the words "Anthropic managed" or "Google managed" decide which row applies.